**Q: In a Claude Messages API `browser_state` block, a tab with an empty title and URL must be a malformed entry, mustn't it?**

No. A `BrowserStateTabEntry` describes one open browser tab in the `tabs` inventory of a `browser_state` block. Its `title` and `url` describe the page the tab is currently showing, and they may be empty strings; a blank tab legitimately has both empty. The `tab_id` is the caller-assigned identifier for the tab. The rule to watch concerns `active`, which marks the tab that is active after the call: whenever `tabs` is non-empty, exactly one entry is marked.